Halfway through a stubborn debugging session in Claude Code, a mobile developer called Kwame decides to switch to a model he used at his previous job. It isn't in the picker, so he types `/model` followed by its name. The command is refused, and he worries that the session has been moved to some other model in the process.

It hasn't. His company's Claude Enterprise admins disabled that model with organization model restrictions, which need Claude Code v2.1.187 or later. Typing `/model <name>` for a restricted model produces this rejection:

```
Model '<name>' is restricted by your organization's settings. Run /model to choose a different model.
```

After that message, the session carries on with whatever model it was already using. Kwame can keep working as is, confirm the active model with `/status`, or run `/model` on its own to choose from the picker, which hides restricted models.